A `content_block_stop` event in a Claude API stream gives an agent loop a per-call starting signal, because every tool call in a streamed response finishes with one of its own. At that moment the loop may launch the tool without waiting for the remainder of the response, provided the tool is read-only and independent of the other calls. Two safeguards apply. The parsed input is validated against the tool's schema before the launch, and the result is thrown away if the response's stop reason turns out to be anything other than `tool_use`.